**How to Use the Build with WordPress Plugin for Claude**

Build with WordPress is a Claude plugin for WordPress projects. These steps follow the usage guidance in its marketplace listing on claude.com.

**1. Ask Claude for a WordPress project.** The plugin contains skills, which are its capabilities for particular kinds of WordPress work. When you ask Claude to build a WordPress project, the right skills activate automatically.

**2. Phrase the request in ordinary language.** The listing suggests trying prompts like these four:

- "I need a custom block that displays team member cards"
- "Help me plan a WooCommerce store for my bakery"
- "I want my site to feel more modern and clean"
- "Check my site for accessibility and performance issues"

The suggestions range from a single component to a store plan, a change of look and a review of an existing site.

**3. Add commerce if the project calls for it.** Among the plugin's skills are those for WooCommerce and Jetpack. The listing says that these skills let you add commerce, preview and deploy.

**4. Preview and deploy the result.** Alongside the WooCommerce and Jetpack skills, the plugin works with WordPress Studio for previews and deployment.